**Readiness check in a fleet deployment**

The Claude Desktop readiness check, a standalone program that confirms a device can run Claude's virtual machine, has a specific role in fleet deployments of Claude Desktop on third-party (3P), the standard app plus a managed configuration for third-party inference. Administrators should run it on one device of each hardware model in the fleet, and do so before the broad rollout. Testing a sample of every model identifies the unsupported ones early.